**Keeping an agent's files together**

Some projects prefer grouping Managed Agents files by agent over splitting them across `environments/`, `vaults/` and `deployments/`. In that arrangement, `agent.md` goes in `agents/<agent-name>/`, with `environment.yaml`, `vault.yaml` and `deployment-<name>.yaml` next to it. Since `vault.yaml` lies outside `vaults/`, it declares `type: vault`. Files named purely for their kind, like `agent.md` or `environment.yaml`, inherit the folder's name. The Anthropic CLI's `ant apply` accepts this as its one-directory-per-agent layout.